**Create External Key (Anthropic beta Organization API)**

Create External Key is the endpoint in Anthropic's beta Organization API that makes a new external key config. The config it creates is owned by the organization of the caller. It is a `POST` to the external keys collection, and no ID appears in the path:

```
POST /v1/organizations/external_keys
```